An open-source maintainer, Kwame, has Claude Code delegate reading work to helper agents: one goes through issues filed by strangers, another through third-party documentation. He wonders what happens if one of those texts contains instructions planted for an AI, and a helper carries them back to his main session.

The risk is called indirect prompt injection: instructions arrive through content that a model reads rather than from the user. The helpers are subagents, which run through Claude Code's Agent tool. Claude Code 2.1.210 hardened the Agent tool against indirect prompt injection via content that a subagent read.

The changelog describes this as hardening. It names no setting to enable and does not claim that the risk is eliminated. Kwame gets the change by running Claude Code 2.1.210 or later.